**Decision guide: where to set Claude Code's starting permission mode**

A permission mode controls which actions Claude takes without asking you first. Where you set the starting mode depends on how many terminal sessions it should cover.

**Only the session you are about to launch.** Use the flag. `claude --permission-mode plan` opens a session for exploring a codebase before changing it, and `claude --permission-mode default` opens one in Manual mode. Non-interactive runs with `-p` accept the same flag.

**All terminal sessions on your machine.** Put `permissions.defaultMode` in `~/.claude/settings.json`. The following makes each one begin in Manual mode, whose config value is `default`:

```json
{
  "permissions": {
    "defaultMode": "default"
  }
}
```

The next session displays `⏸ manual mode on` in its status bar.

**All terminal sessions in one project.** Use the same key in the project's `.claude/settings.json`. Any value works for terminal sessions apart from `auto` and `bypassPermissions`. This choice doesn't reach the VS Code extension, which ignores project settings when picking a starting mode.

**All terminal sessions in an organization.** Set the key in managed settings. Until a server-managed value has been cached, a session may still begin in a different mode.

**When several apply.** The flag is consulted first, then the settings files, then the built-in default. Among the files, a project or managed default outranks the one in `~/.claude/settings.json` for terminal sessions. A developer whose personal default is `default` therefore starts in `acceptEdits` inside a project that sets `acceptEdits`, and can still pass `--permission-mode plan` for one launch.